**Q: Am I right that my Legal Builder Hub settings won't get wiped when the plugin updates? And which registries does the config start with?**

Yes, your settings are kept. Anthropic's Legal Builder Hub plugin, in the claude-for-legal repository, stores its configuration in this file, which survives plugin updates:

```
~/.claude/plugins/config/claude-for-legal/legal-builder-hub/CLAUDE.md
```

The default registry list in that file, meaning the GitHub registries of community skills, ships empty except for `lpm-skills`. To add registries you trust, either use the `/legal-builder-hub:registry-browser` command or edit the `CLAUDE.md` file directly.